**Why to include details upfront in an Android refund request for Claude**

Putting the relevant details in your first message lets the Claude Support team help with a refund request. The team can't move straight to the refund: it must first check whether you are eligible, and it assists only after that check. This is the process for a subscription that is currently active and was purchased on Claude for Android.